**We rewrote an old message on the same turn that we fell back to an older model, and the request went through. Did we get away with it?**

You got one request of delay. Under preserved thinking on the Claude API, an older model that cannot read Claude Fable 5.1's thinking blocks has them dropped by the model check, so the prefix check (is the conversation before the block unchanged?) never saw them. The rewritten message remains in your history. On the next Claude Fable 5.1 turn, the edit surfaces as an ordinary prefix break. What you see depends on `prefix_mismatch_behavior`: a 400 in `"error"` mode, or a `prefix_binding_mismatch` drop in `"drop_block"` mode.